**Our reviewer can already read the diff in the eval report, so writing `change.md` feels like busywork. Can I drop it? We use the claude-api skill's report builder.**

Keep it, because the two files feed different parts of the Harness Changes panel. `change.patch` supplies the diff view of the harness files you edited. `change.md` supplies the rationale: what changed and why. Its first non-heading line also serves as the variant's one-line description.

With `change.md` missing, the panel has no rationale, and your reviewer sees that a metric moved without learning what caused it. With `change.patch` missing, the diff view disappears instead. Both files belong in every non-baseline variant (`v1`, `v2` and so on), and neither omission triggers an error.